**Grayed-out Auto option on Bedrock, Foundry, or Agent Platform**

Suppose Opus 4.6 or Sonnet 4.6 is selected in Claude Desktop's Code tab, requests go through Amazon Bedrock, Microsoft Foundry, or Google Cloud's Agent Platform (previously called Vertex AI), and the **Auto** permission mode appears grayed out with `Not available for the selected model`. The fix is to look up the installed version and update the app, because those two models need Desktop v6.28899.2 or later for auto mode on third-party providers. Otherwise these providers offer auto mode for the same models the Anthropic API does: Opus and Sonnet from 4.6 on, Haiku 5.5, and Fable models.